# Kickoff agenda: setting expectations for a Claude Academy training report

Before building a report on the Admin API's Claude Academy enrollments (members' course records, listed by `GET /v1/organizations/academy/enrollments`), cover these four items with the people who asked for it.

**Item 1: Is the data reachable?** An organization with HIPAA readiness enabled can't use the endpoint. It receives a 404, and no fix exists. A key for a parent organization draws the very same 404, so a failed trial request calls for ruling out both before the project is dropped.

**Item 2: How detailed can the report be?** Short of `completed`, `status.type` distinguishes `enrolled` (no lesson started and no quiz taken on Claude Academy), `in_progress` (a lesson started or a quiz taken) and `withdrawn` (the member withdrew). Requests for scores, quiz attempts, time spent or lesson-by-lesson progress can't be met from enrollments.

**Item 3: Whose courses will appear?** The earlier of two events decides. If the member first enrolled on Claude Academy, the enrollment counts toward the organization or personal account in use at sign-up. If the member first brought the course over from Skilljar, the former course site, it counts toward the organization or personal account in use when they first brought courses over. Later arrivals from Skilljar can count toward the organization too, if any of those earlier courses does. A member whose course sits on a personal account can move it to the organization, after which it counts there.

**Item 4: Which numbers may surprise readers?** A chart of sign-ups by month uses `created_at`, the time of first enrollment, and Skilljar enrollments keep their Skilljar date there. Totals can also fall, because an enrollment is deleted when a member deletes their Claude Academy data or Claude account.